# Decision Guide: Images and Documents in Long Claude API Conversations

With preserved thinking, the Claude API accepts a replayed `thinking` block only if the earlier conversation still matches what it was when the block was produced (the prefix check). Images and documents in past turns are part of that conversation, so choices about media are best made before the first send.

**The images are large.** Downscale them at ingestion. Resizing a stored turn later counts as an edit, as does dropping the media or swapping in a placeholder. The diagnosis pattern is `media_stripped`, with kind `blocks_removed` or `blocks_modified`.

**The images come from a tool.** Return them inside the `tool_result` of the tool that produced them. Server-side context editing can then clear them, and the client needs no cap of its own.

**The images arrive in user turns and a cap cannot be avoided.** Strip deterministically, and strip down to the cap minus some headroom. Accept the cost: each time the conversation crosses the cap, the history is edited.

**The media is URL-sourced and the URL rotates.** What the check compares is the bytes, so a new URL string pointing at identical bytes passes. If the bytes differ from the first fetch, the check fails with pattern `image_url_resigned` and kind `media_content_changed`. Re-uploads and URL re-signing code are the places to inspect.

**The content will be referenced across turns.** Send it as a `file_id` or as base64 starting with the very first request. Converting an earlier block away from a `url` source midway does not repair anything, since that conversion is an edit in its own right.